An accounting firm's internal reporting tool is written in Python. Its developer pastes two long blocks of guidance into every conversation: one on handling Excel workbooks, and one on the firm's own method for closing the month.

Claude Managed Agents replaces this with skills, reusable packages of expertise that load on demand. Excel work is covered by Anthropic's pre-built `xlsx` skill. The firm's method can become a custom skill, created through the Skills API and referenced by its ID. Both go in the `skills` list when the Python SDK creates the agent:

```python
agent = client.beta.agents.create(
    name="Financial Agent",
    model="claude-opus-5-6",
    system="You are a financial analysis agent.",
    skills=[
        {"type": "anthropic", "skill_id": "xlsx"},
        {"type": "custom", "skill_id": "skill_abc123", "version": "latest"},
    ]
)
```

Each entry is a dictionary with `type`, `skill_id` and an optional `version`. Here `skill_abc123` stands for the ID of the firm's custom skill. Agent creation uses the beta `managed-agents-2026-04-01`.